**Worked example: finding out why repeat bookings fell**

Maya runs a small studio and doesn't consider herself a numbers person. She is following Claude Academy's AI Fluency for Small Businesses course, which says that AI can help owners who aren't data-savvy through brainstorming, spreadsheet formulas, and plain-language explanations of their numbers.

She wants to practice one full Delegation-Diligence loop, which means deciding what to hand to AI and then taking responsibility for the result. The course suggests starting from a real document that is already familiar, such as a sales report, customer feedback summary, or inventory list. Maya picks last quarter's sales report, which she has read before, and prepares a safe copy.

Before opening the AI tool, she writes a brief:

- **Goal:** Her first draft reads "analyze my sales data." The course advises being specific, so she changes it to "understand why repeat bookings dropped last quarter."
- **What she already suspects (2–3 observations):** The drop looks sharpest in the final month, and weekday bookings seem weaker than weekend ones.
- **Useful output:** The course offers a summary, specific trends, or a list of anomalies as possibilities. She chooses specific trends.

A clearer brief makes the output easier to evaluate, and Maya now has written expectations to compare with the response.

Once the response arrives, she moves to Diligence, the half of the loop that asks whether AI got it right and whether she is owning the result. She verifies each reported trend against what she knows, starting with her two observations. If the findings lead to a message for customers, she is transparent about the role AI played. Whatever she acts on, she stands behind as her own.